`block.text()` is the optional text accessor on a content block in the Anthropic Java SDK. A `Message` returned by the Claude Messages API exposes its blocks through `message.content()`. Calling `ifPresent` on the result of `block.text()` runs the lambda only when that block holds text, and `textBlock.text()` inside the lambda supplies the words that `IO.println` prints.

```java
Message message = client.messages().create(params);
for (var block : message.content()) {
    block.text().ifPresent(textBlock -> IO.println(textBlock.text()));
}
```

Here `client` is the SDK client and `params` is a built `MessageCreateParams`.